# Runbook: credit figures look different after Claude for Government 2026.12.16.1

Use this runbook when a spreadsheet or monthly report built on an organization's **Analytics** page stops matching earlier months.

**Step 1. Look for renamed fields.** The release made a breaking change to the CSV exports.

| File | Old name | New name |
|---|---|---|
| Credit burndown | `spend_usd` | `account_spend_usd` |
| `export_info.csv` | `credit_from` | `credit_burndown_from` |
| `export_info.csv` | `credit_to` | `credit_burndown_to` |

**Step 2. Look at file names.** The **Credit top-ups** download changed from a date range in its name to one date.

**Step 3. Reread the burndown and days remaining.** Both figures were changed to count the spend of all active organizations on the organization's billing account. If other active organizations share that account, their spend is part of what the page shows.

**Step 4. Expect older top-ups.** The Credit top-ups export used to stop at the last 30 or 90 days, and the release removed that cutoff. A sum over the whole file can therefore include top-ups that earlier exports left out.

**Step 5. Don't chase a missing empty file.** Empty credit files were dropped from the **Download** menu and from the ZIP archive that the menu offers.

**Step 6. Ask or escalate.** If a difference remains, open **Ask Claude** in the Admin Console, added in release 2026.12.07.1. Credits and usage are among the topics administrators can ask it about, along with settings and members, and it can draft a support case.